**I'm scheduling chained Claude API calls and want each one to hit the prompt cache. Which timestamp do I measure the expiry from?**

Measure from the moment the previous request started. The lifetime (TTL) of a prompt cache entry runs from the start of the request that writes or reads it, not from the end of its response, so generation time is spent out of the TTL. The window left for the next call is the lifetime minus the generation time. Suppose a request begins at 10:00:00 with the 5-minute lifetime and its response takes two minutes to generate. The follow-up has about three minutes left and should start by 10:05:00. When responses run long enough to eat the window, the 1-hour cache TTL is the alternative.